**Glossary: terms for Claude API agents that both think and call tools**

**Thinking with tool use.** A Messages API request can turn on thinking and supply `tools` together. Claude then reasons about which tool to pick and about how to handle what the tool returns. Two limitations apply: `tool_choice` is restricted, and `thinking` blocks have to be returned to the API.

**Manual extended thinking.** The legacy mode, set with `thinking: {"type": "enabled", "budget_tokens": N}`. Its only supported `tool_choice` values are `{"type": "auto"}`, which is the default, and `{"type": "none"}`, so it cannot force a tool call. Claude 4.7 and later models reject this mode with a 400 error.

**Adaptive thinking.** The mode set with `thinking: {"type": "adaptive"}`, in which Claude decides when and how much to think. It accepts forced tool use, except on certain models that Anthropic lists as exceptions, so check your model before relying on it.

**Thinking block.** A content block whose `type` is `thinking`. During tool use, the blocks from the last assistant message must be passed back to the API. A block still goes back when its `thinking` field is empty, as happens with `display: "omitted"`, the default on Claude 4.7 and later models.

**Preserving thinking.** The practice of echoing the response's entire `content` array, unchanged, ahead of the tool result. In the Anthropic Python SDK, where `response` is the reply that called the tool, the echoed message is:

```python
{"role": "assistant", "content": response.content}
```

**Interleaved thinking.** Thinking that happens between tool calls, letting Claude reason about each result before it acts again. Adaptive thinking provides it with no extra setting. Manual extended thinking gets it only when the request includes the `interleaved-thinking-2025-05-14` beta header, and only on models that support the header.